**The Requires endpoint badge in Inference hooks settings**

**Requires endpoint** is a badge shown on **Enforce verdicts** in the Inference hooks settings page of claude.ai, for Claude Enterprise organizations. It indicates that no AI security server address has been saved, so enforcement stays off. To supply the address, click **Configure**, which opens the **Set up endpoint** dialog box, and fill in **Endpoint URL** with the `https://` URL that receives verdict requests. Only `https://` URLs are accepted, and clicking **Next** saves the endpoint.